Who is asking, what data is involved and how broad the scope is can each take a data access, deletion or correction request out of templated handling. A minor or someone acting for one, a regulatory authority, or a current or former employee with an active dispute or HR matter prompts escalation. So does a minor's data, data under a litigation hold, special category data (health, biometric, genetic) or data processed in a jurisdiction with unique requirements. An unusually broad scope or apparent fishing expedition has the same effect. These are the data subject request triggers in the legal-response skill of Anthropic's Legal Productivity Plugin.